Freight quotes at a shipping broker are negotiated by an agent on Claude Fable 5.2. The team would like a different model to condense old negotiation history, with the recent turns and their reasoning left usable.

On-demand compaction on the Claude API (beta `compact-2026-09-04`; check model and platform availability first) allows this. Its request can name another supported model, whereas threshold compaction uses the model named in the request. Its summarizer also always reads the earlier thinking.

The choice of summarizer carries one condition. Claude Fable 5.2 has preserved thinking, the check that validates replayed `thinking` blocks. Thinking in the kept turns stays valid only if every compaction request made since that thinking was produced ran on a model with preserved thinking. One compaction on a model without it is enough to break that condition, so the team picks a summarizer that both supports the beta and has preserved thinking.